Customers of a bookkeeping software company get help over video calls, and on busy mornings several arrive at once. The help desk manager, Tomás, wants his agents working from one desktop program, with some order to who is admitted next.

His need matches the "support operations dashboard" scenario in the Zoom plugin from Anthropic's knowledge-work-plugins repository. It appears in the plugin's Meeting SDK Electron skill, which covers building Zoom meetings into Electron desktop apps. In this scenario, agents join support sessions from the desktop app. During a session they use the participants, chat and share modules for assistance workflows. Queue handling comes from automating the waiting room and the host controls.

For Tomás, the outline assigns each concern to a part of the design: joining happens in the desktop app, helping a customer relies on those three modules, and the morning queue is handled by waiting room and host control automation.